**We're moving a Claude Platform on AWS worker from my machine to EC2, and later to pods using IRSA. No credentials file will exist there. What signs the requests, and how do I test it?**

SigV4 authentication needs AWS credentials configured with a method that the SDK supports, and the AWS default credential provider chain has sources beyond files. On EC2, it includes the instance metadata service (IMDS). For IRSA, and for GitHub Actions too, it includes web identity through `AWS_WEB_IDENTITY_TOKEN_FILE` and `AWS_ROLE_ARN`. ECS container credentials are in the chain as well.

To confirm that the credentials in each environment are working, run:

```bash
aws sts get-caller-identity
```